The fake server in a parking-payments app's test suite rejects every call that the Anthropic SDK makes. It was written to look for the key in `x-api-key`, and the captured requests have no such header, although the same calls succeed against the real API.

Nothing is broken. The Claude Managed Agents (beta) endpoints accept an API key in either of two places: the `x-api-key` header, or `Authorization: Bearer <key>`. SDK releases that send `anthropic-version: 2026-10-21` use the Bearer form, so their requests include these lines:

```
anthropic-version: 2026-10-21
Authorization: Bearer <key>
```

The fix belongs in the fake server, which should accept both forms just as the real endpoints do. Any hand-written scripts in the project that pass the key through `x-api-key` can stay as they are.